**Q: How is Claude Academy's "Claude for personal use" collection organized? What's actually in it?**

It has two parts and five items in total.

"Start here" holds three:
- Claude 101
- Getting started with Claude
- Explore what Claude can do for you

"Build your AI fluency" holds two:
- AI Fluency: Framework and foundations
- AI capabilities and limitations

The first part is about beginning to work with Claude itself. The second covers how to collaborate with AI well and what large language models can and cannot do.